**The end-customer ZDR eligibility workflow**

The eligibility workflow for offering zero data retention (ZDR) to your own customers (end customers) on Claude Platform applies to certain models and has three parts:

1. Check your end customers against Anthropic's criteria. One method is to match them against Anthropic's eligibility list on your own systems.
2. Separate eligible traffic from other traffic.
3. Once you have created user profiles, mark the end customers who are eligible.